Sometimes a person wants to hand Claude a particular document kept behind an MCP server, for instance an event agenda stored in a booking system. The MCP server can make that possible by exposing the data as something selectable: in Claude Code or the Claude app, it appears as a menu entry that the person picks and attaches to a message. Data that an MCP server offers in this way is called a resource.